`model-context-window-exceeded-2025-08-26` is a beta header that matters on Claude Opus 4.1. Without it, that model returns a 400 error when the input plus `max_tokens` exceeds the context window. Claude Opus 5.6 behaves differently: it accepts the request if the input fits, and a response that fills the window stops with the reason `model_context_window_exceeded`.